A simple query should not set off an expensive workflow involving many agents, so a system should be built to match its effort to the request. The reason is that coordinating multiple agents uses tokens quickly and adds architectural and operational complexity in proportion to the power gained, which makes sense only where the business value of the task justifies the expense. Anthropic lists this among the implementation considerations for multi-agent systems in its guide "Building Effective AI Agents."